A farming cooperative logs crop inspections by having Claude turn field notes into JSON that follows a fixed schema. The developer put a model alias in the request rather than a full model name, expecting the service to roll forward to newer releases without any edits. Months later, it's still being answered by a Claude 5.5 or earlier model.

That is the designed behavior of structured outputs, the Claude API feature that constrains a response to a JSON schema. For Claude Mythos Preview and every model numbered 5.5 or lower, an alias doesn't carry a request with a schema over to a later model. The move happens only when the later model is named, either in `model` or in a `fallbacks` entry for server-side fallback. To upgrade, the cooperative's developer writes the later model's name, such as `claude-sonnet-5-6`, into `model`.